`access_denied` is what a pre-launch Linked billing app (Claude Platform OAuth, beta) receives when a person who isn't on its **Test users** list tries to link an organization, is refused by the approval page, and then goes back to the app. The developer has no setting that opens the app wider at this stage: **Who can link** reads **Test users only** and can't be changed until the app is live.